**We refresh daily, and each time Claude hands us a new refresh token. So why does `refresh_token_expires_in` keep shrinking?**

The expiry isn't a sliding window. In Claude Platform OAuth, currently a beta that might not suit production use, a `refresh_token` lives up to 1 year counted from the authorization code exchange. Refreshing swaps the token for a new one but doesn't push that limit back, so the seconds remaining fall no matter how often you refresh.

Watching that field is the right habit. Whenever a response includes `refresh_token_expires_in` or `expires_in`, take the lifetime from the response and not from the published figures of "up to 1 year" and "up to 1 hour".